Marcus, a marketing analyst, reads that Claude can work with his Outlook email and SharePoint files. His company is on the Claude Team plan, yet he cannot sign in with his Microsoft account, and he wonders whether the plan is the obstacle.

The plan qualifies. As of October 16, 2025, the Microsoft 365 connector for Claude, which gives Claude access to a user's documents, communications and calendar, was available to all Claude Team and Enterprise plan customers. The condition to check is the order of setup. Administrators must first enable the connector for their organization, and only then can individual users authenticate with their accounts. Marcus should ask his administrator whether the connector has been enabled for the company. Once it has, he can authenticate with his own account.